**Q: What does `server-card/check` in the MCP Inspector CLI actually test? My report always shows "Live connection" as skipped, and I can't get it to run.**

The report on a Server Card's hosting has five groups:

- **Document:** reachable, valid against the v1 Server Card schema, media type `application/mcp-server-card+json`, and HTTPS.
- **CORS preflight:** status, `Allow-Origin`, `Allow-Methods` and `Allow-Headers`.
- **CORS on GET:** `Allow-Origin` and `Expose-Headers`.
- **Caching:** `Cache-Control`, `ETag`, and a 304 on revalidate.
- **Consistency:** comparing the card with the live server.

"Live connection" belongs to Consistency, which is always skipped in the CLI, because `server-card/check` doesn't connect to the server. The Inspector web client's browser probe has no CLI equivalent either. Skipped checks aren't counted as failures.